The CloudFormation template, or its Terraform counterpart, defines the AWS resources for customer-owned storage on Amazon S3 under Enterprise Frontier Safeguards (EFS), which is in beta. Customer-owned storage keeps a workspace's Sealed Safety Data in a bucket in your own cloud account. The Claude Console hands you the file at the **Create in AWS** step. It spells out the full policy of each role, including every action and every condition, so read it through before you run it.